# Runbook: the nightly Claude usage import

This job loads daily token totals from the Usage and Cost Analytics API (beta) with the Python SDK.

**1. Pick the window.** One request covers 31 days at most, or 24 hours with `1m` buckets. `starting_at` can't precede January 1, 2026, and must fall within the last 456 days. Because the job sets `time_bucket_width`, it must send `ending_at`. The legacy Usage and Cost API paged forward through any range; here a longer range becomes several requests.

**2. Fetch.**

```python
client = anthropic.Anthropic()

rows = client.beta.organization.analytics.usage.list(
    starting_at="2026-09-01T00:00:00Z",
    ending_at="2026-09-08T00:00:00Z",
    time_bucket_width="1d",
    group_by=["model"],
    limit=1000,
)

for row in rows:
    print(f"{row.starting_at} {row.group.model}: {row.usage.total_tokens}")
```

The query parameters `order_by=time&order=asc` put the days in chronological order.

**3. Fill gaps carefully.** Group rows by `starting_at` and write zeros for days with no rows. Leave recent days blank, since their data might still be on the way.

**4. Record freshness.** Every response has a `data_refreshed_at` timestamp. Usage after it is missing or partial, and earlier usage might be incomplete as well. Refreshes typically land within 4 hours and can take up to 24, slower than the roughly 30 minutes of legacy usage data (legacy cost data was daily).

**5. Handle the empty case.** If `data_refreshed_at` is `null` and `data` is empty, no data is available for any part of the range. Don't store zeros for it.

**6. Overwrite, don't append.** Values can change after they first appear, and no date exists after which a month is final, so reload earlier days and replace the stored figures.